**Q: Zoom Virtual Agent docs and samples use different names. Which one should my code follow?**

Follow the docs for meaning, and map the old names from the samples. That is the advice of the virtual-agent skill in the partner-built Zoom plugin for Claude, whose versioning and drift reference says: "Integration code should follow current docs semantics while mapping legacy symbol names from samples."

The mismatch exists because the current docs and product naming say "Virtual Agent", while the sample repo still includes legacy terms such as "virtual-assistant", "liveSDK" and `ZMLiveSDKWebviewController`. If you borrow from a sample that uses `ZMLiveSDKWebviewController`, for instance, the skill's advice is to map that legacy symbol name while the integration itself follows the semantics of the current docs.